Less context gets used when the documents an agent pulls in are small. Because agents working with Agent Skills fetch supplementary documentation on demand rather than at startup, the size of each individual file affects how much context a read consumes. This is why skill authors are advised to keep every file in the optional `references/` directory focused instead of letting it grow broad.